To let Zoom support trace a failing web session, open the browser's DevTools, switch to the Network tab and find the right request. A Video SDK Web app makes one beginning `lsdk?topic...`, while a Meeting SDK Web app makes one beginning `info?meetingNumber...`. Click it, look under Response Headers and copy the value of `x-zm-trackingid` into the support ticket. That value is the Web Tracking ID, which the Zoom plugin's "SDK Logs & Troubleshooting" reference, in Anthropic's knowledge-work-plugins repository, describes as essential for Zoom support to investigate Web SDK issues.